A debugging script for a restaurant ordering agent on `claude-sonnet-5-6` reads the position out of a 400 error, looks up that index in the saved history, and lands on the wrong message. The error is the Claude API's "The block is bound to a different conversation", raised when a thinking block fails preserved thinking's prefix check.

The history contains two user messages in a row. The error counts such a message, and any `role: "system"` message, as part of the message before it, so the position it names can be lower than the array index.

An `input_transformations` entry avoids this. Its `path`, such as `messages.1.content.0`, counts every message separately and always gives the block's place as sent. To get these entries, the script sends the beta header `thinking-binding-controls-2026-08-01` and sets `thinking.block_binding.prefix_mismatch_behavior` to `"drop_block"`, with `thinking.type` set to `"adaptive"`.